**`model` sits outside the conversation record**

`model`, the request field that selects which model answers on the Claude API, is excluded from the conversation record covered by a `thinking` block's `signature`. Sending `claude-opus-5` on one turn and `claude-fable-5-1` on the next is therefore no edit. The prefix check, which verifies that the conversation before a block is unchanged, never fails because of a model switch by itself. A separate test, the model check, decides whether the new model reads the block.